Covered Models are the Claude models that require 30-day data retention; Claude Fable 5 is one example. In a Claude Enterprise organization that has applied the HIPAA configuration, members can use Covered Models in Claude Code (local mode) and Cowork (local mode), and Anthropic's Business Associate Agreement (BAA) covers that use. Local mode refers to sessions on a member's own computer. The exception concerns zero data retention (ZDR): while an organization has ZDR for Claude Code, Covered Models aren't available in Claude Code unless Anthropic has expressly authorized it for that organization.